A museum's audio-guide generator calls Claude through Claude Models on Google Cloud (Anthropic managed), and the team has decided to switch to Claude Models on Google Cloud (Google managed), which Google operates. The developer wants a task list for the ticket. The move has five steps:

1. Set up access for the project and for the identity that makes the calls.
2. Install the SDK package that provides the Google managed client.
3. Replace the import and the code that creates the client.
4. Check model IDs, and confirm that the code uses no unsupported feature.
5. Run a test request to check the setup, then run the generator's own code.

One more item belongs on the ticket before visitors depend on the new setup. Google Cloud manages the rate limits for the Google managed offering, so read about them before moving production traffic.